# Worked Example: Frontmatter for a docx Skill

Every skill for Claude has a SKILL.md file made of YAML frontmatter (metadata at the top) and a Markdown body of instructions. The skill-creator skill in Anthropic's financial-services repository (financial-analysis vertical plugin) gives rules for the frontmatter and a sample description for a `docx` skill. Placed in frontmatter, the sample reads:

```yaml
---
name: docx
description: "Comprehensive document creation, editing, and analysis with support for tracked changes, comments, formatting preservation, and text extraction. Use when Claude needs to work with professional documents (.docx files) for: (1) Creating new documents, (2) Modifying or editing content, (3) Working with tracked changes, (4) Adding comments, or any other document tasks"
---
```

Only two fields appear. The skill-creator skill says to write `name`, which holds the skill name, and `description`, and to include no other fields.

The description has two parts because of the job it does. The skill-creator skill calls it the primary triggering mechanism, the text that helps Claude understand when to use the skill, so it should cover both what the skill does and the specific triggers or contexts for it. In the sample, the first sentence lists the capabilities. The second opens with "Use when" and numbers the situations that call for the skill.

All of the "when to use" information goes into this field. The body is loaded only after the skill triggers, so a "When to Use This Skill" section placed there is not helpful to Claude.

One more writing guideline governs SKILL.md: always use imperative/infinitive form.